**Works on my laptop, fails when the agent runs it**

Same script, same Claude API key. Locally it's fine. Inside a Claude Managed Agents cloud sandbox with `limited` networking, some requests error out. How can a working key fail?

**Answer:** The key can be valid and the call still refused, because the Claude API restricts certain calls that come from code in a `limited` cloud sandbox. Managed Agents is in beta, with header `managed-agents-2026-04-01`. Restricted calls come back as 400 or 403, often with text such as `Requests sent from a sandbox with restricted network access are not allowed to use this endpoint.` Move those calls out of the sandbox. File uploads and downloads can fail with a 404 that names no cause; if another organization owns the key, move those out as well.